**The `/v2` suffix in the Anthropic Go SDK import path**

`github.com/anthropics/anthropic-sdk-go/v2` is the import path of the Anthropic Go SDK, and the trailing `/v2` is part of it. This path supplies the `anthropic` types, such as `anthropic.BetaTool`. The subpackage keeps the suffix in the middle of its path: `github.com/anthropics/anthropic-sdk-go/v2/toolrunner` supplies the helper that builds tools for the beta tool runner.

```go
import (
    "github.com/anthropics/anthropic-sdk-go/v2"
    "github.com/anthropics/anthropic-sdk-go/v2/toolrunner"
)
```